# Reference card: `anthropic-beta` values for Anthropic-provided tools

Most tools that Anthropic provides on the Claude API work without a beta header. The exceptions are listed first. Server tools run on Anthropic's infrastructure, and client tools are executed by your application.

| Tool | `type` | Execution | Header value |
| --- | --- | --- | --- |
| Advisor | `advisor_20260301` | Server | `advisor-tool-2026-03-01` |
| MCP connector | `mcp_toolset` | Server | `mcp-client-2026-11-21`, `mcp-client-2026-09-15` or `mcp-client-2025-11-20` |
| Computer use (beta) | `computer_20251124` | Client | `computer-use-2025-11-24` |
| Computer use (beta) | `computer_20250124` | Client | `computer-use-2025-01-24` |

**MCP connector.** Pick the value that your platform accepts. This tool is unusual because `mcp_toolset` has no date in it: the header is where its version lives.

**Computer use.** The two beta types are available on the models listed for them. Their stable successor is `computer_toolset_20260801`, which needs no header.

**Sent without any beta header**

- Browser use, whose first version is `browser_toolset_20260801`
- Memory, `memory_20250818`
- Bash, `bash_20250124`
- Wait, `wait_20261101`, which is part of async tools
- Web search, web fetch, code execution and tool search, all on the server side

For example, a request that declares `bash_20250124`, `memory_20250818` and web search needs no beta header for its tools. Adding the advisor tool to that request means sending `advisor-tool-2026-03-01`.